**Q: New here. When Claude makes me a "doc," what is it exactly? Will I lose it if I can't find the chat again?**

You won't need the original chat. In Claude Docs, a doc is a rich-text document saved to your Claude account. Every doc you create is kept in the Artifacts tab, so you can find it again from any conversation.

As rich text, a doc can include headings, tables, and other formatting. It can also have more than one tab, which work like the sections of a notebook. A project doc, for example, could hold the plan in one tab and meeting notes in another, and you would reopen the whole thing from the Artifacts tab.